**"Nobody told me who can get at my chats"**

Months after joining a travel company, a customer support agent hears that her conversations with Claude could be exported. She cannot recall ever being told and wonders when this is communicated.

Her company is on the Team plan. For Claude for Work accounts, on either the Team or Enterprise plan, details about data access and control are shared with the member when the account is set up.

Those points are worth restating. The organization's designated Primary Owner manages the account and all associated data, can request data exports that may contain conversations with Claude, uploaded files and usage patterns, and can remove a member's access if necessary. If the agent still has questions about data privacy in her account, she is encouraged to contact her organization's account owner or owners.